**Decision guide: how much human review does a modernization change get?**

Anthropic's code modernization guide of September 23, 2026 calls the agreed, tiered review path for agent-produced changes the promotion policy. These questions apply its rules.

**Is there a hard deadline?** If so, for instance a runtime losing support, the project needs a faster policy with lighter human review, plus an explicit agreement to accept more risk per change. A longer timeline leaves room for deeper human review and a slower cutover. The guide says this point between speed and depth is worth locking in before the work starts.

**Does the organization have its own change or risk classification?** Use it if it exists. Either way, tier changes by blast radius and agent confidence.

**Is the change on a critical path?** Critical paths keep full human review.

**Does the same kind of flag keep coming back?** Group and analyze flagged changes over time. A recurring flag calls for fixing its cause in the agentic workflow or in the certificate (the conditions every change must meet), instead of reviewing each instance.

**Where should subject matter experts (SMEs) look?** Their judgment is the scarce input. They should be able to reach the highest-risk changes directly, along with the flagged agent decisions within them, without working through large diffs. A small number of expert hours then covers the changes carrying the most risk.

**What should reviewers be shown?** Settle the output format with them: which information and format make review fastest, and which signals inspire more confidence than others. They should also review early sample outputs in Step 5, the stage where the agentic workflow is built and refined.